**Q: My report shows 55% month-over-month growth. If I understand correctly, Anthropic's `/validate-data` skill would have me question a number that high rather than just accept it?**

Yes. Among its magnitude checks, the quick plausibility tests it applies to key numbers, the `/validate-data` skill in Anthropic's Data Analyst plugin asks of growth rates: "Is 50%+ MoM growth realistic, or is there a data issue?" MoM stands for month-over-month, so 55% falls within that range. The check is phrased as a question, so it does not declare the figure wrong.

Two related checks may apply to the same report. For averages, the skill asks whether the average is reasonable given what you know about the distribution. For percentages, it asks whether segment percentages sum to about 100%.